`stop_sequences` is one of four request traits that can limit where a Claude turn pauses under Resumable Messages, a Claude API beta feature, although only some requests with `stop_sequences` are affected. The other three are a strict tool, an output format, and a model that can't continue an incomplete block. For such requests, a pause can come only directly after a server tool call or a server tool result.